**No connect button on the connector page, just "Request". Claude Team plan. Bug?**

It isn't a bug. On a Claude Team or Enterprise plan, what a connector's page shows depends on whether that connector has been added for your organization. If it hasn't been added, a member sees **Request**, or a note to ask an organization Owner, in place of the connect button.

A connector links Claude to an outside app such as a calendar or issue tracker, and on these plans an Owner adds it for the organization first. After the Owner has done that, you connect with your own account by selecting **Connect to Claude** or **Add**, whichever the page shows.